A parser that Oluwaseun wrote for his fintech team's test suite assumes every value in a response is a plain string. He is about to build a fixture for the call that fetches an agent's memory container from Amazon Bedrock, and he wants realistic values.

The call is the beta Claude Managed Agents endpoint Retrieve a Memory Store, `GET /anthropic/v1/memory_stores/{memory_store_id}`, which returns a named container for agent memories. Its documented example response includes these values, among others:

```json
{
  "archived_at": null,
  "backend": {
    "type": "managed"
  },
  "metadata": {},
  "resource_arn": null,
  "type": "memory_store"
}
```

Here `type` is the string `"memory_store"`, `backend` is a nested object whose `type` is `"managed"`, and `metadata` is an empty object. Both `archived_at` and `resource_arn` are `null`, so his parser must handle nulls and objects to read this example.